**Q: The security patch my model generated also renamed things, reformatted two files and restructured a helper. How do I get it to stop doing all that?**

Ask for less in the prompt. Anthropic's guide "Using LLMs to secure source code" (May 27, 2026) advises simplifying generated patches that are too invasive, because minimal patches are easier to review and less likely to introduce new bugs. Its suggested instruction is to prompt for "the smallest change that fixes the root cause—no refactoring, no drive-by cleanups, no reformatting." The patch still has to address the root cause of the vulnerability. What gets removed is the unrelated work around it, such as the renames and reformatting that you saw.